Over a colleague's shoulder, an employment lawyer sees code scrolling down a screen and concludes that the tool isn't meant for someone like him. Mark Pike, a product lawyer at Anthropic who doesn't know how to code, had a similar first reaction to Claude Code. "The first time I saw Claude Code, it looked like something from the Matrix," he recalls in Anthropic's December 2025 article on its legal team. "Lines of code scrolling by, intimidating at first glance. But then I just typed a normal sentence, describing what I wanted. And it worked." Anthropic draws a piece of guidance for lawyers adopting AI from that experience: use natural language to describe what you need.